Searching the Rust SDK for a class that polls for agent jobs turns up nothing, and the developer of a drone-survey pipeline wonders whether he has the wrong version. He wants the agent's image-processing commands to run on his own hardware.

Nothing is broken. For Claude Managed Agents self-hosted environments, the worker helpers (`EnvironmentWorker`, which wraps the poll, dispatch and tool-execute loop, and the poller) exist only in the Python, TypeScript and Go SDKs. Rust lacks them, as do Java, Ruby, PHP and C#.

He can build the worker in one of those three languages or run it from the `ant` CLI with `ant beta:worker poll`. Two limits affect the choice. The CLI worker does not mount memory stores, so sessions that use one need the SDK worker. And none of these pre-built options support Claude Models on Google Cloud (Anthropic managed), where you write the worker yourself.